Designing the fix for a privacy risk is engineering's job in the workflow that Anthropic's `claude-for-legal` repository defines for Privacy Impact Assessments (PIAs). Claude's part is to describe what needs mitigating, and the design of the mitigation is left to the engineers. This split of responsibility appears in the list of things not done by the `pia-generation` skill, which ships in the `privacy-legal` plugin.